**Who creates the tunnel: the Console or the setup component?**

An MCP tunnel for Claude Platform (research preview) can originate in two places. Someone can create it in the Claude Console and record its ID, or the setup component can create it during a Docker Compose install. Automatic creation is possible only with programmatic access; with manual provisioning, the Console is always the starting point. Under programmatic access the choice is made by one variable, `TUNNEL_ID`: omit it to get a new tunnel, or supply the recorded ID to reuse one.

```bash
# Omit for a new tunnel; uncomment to reuse a Console tunnel
# export TUNNEL_ID=tnl_...
docker compose run --rm setup
```